**Q: Our team keeps charts, experiments and feature flags in Amplitude. Am I right that the Amplitude connector lets me query those without leaving my AI assistant?**

Yes, that is what its listing in the Claude marketplace says. The listing describes the Amplitude MCP server, the component that integrates AI assistants with your product data. According to that description, you can do three things with the data, namely search it, analyze it and query it, and you can do them directly from your AI interface. Five kinds of Amplitude content are named: charts, dashboards, experiments, feature flags and metrics. Your charts, experiments and feature flags are therefore all among the named items, along with dashboards and metrics.